**Q: What does the estate-and-tax-brief skill get from Schwab, and how does it know which accounts belong to my client's family?**

In Step 4 of that skill, part of Anthropic's Claude for Financial Advisors plugin, the custodian (Schwab is the example) supplies each account's actual registration or titling: individual, joint, IRA/Roth or trust, and if trust, which one. It also supplies the account's owners and their roles, plus the named beneficiaries on file where the custodian reports them.

A custodian knows accounts, not households. For that reason the skill tells Claude to find the household's accounts first, following the plugin's rule file `partials/rules/account-only-systems.md`.